At a small travel startup, a product manager keeps writing feature requests that engineers send back because the existing code cannot support them. The designer beside him has finished mockups in Figma but cannot show anyone a version that works. Neither of them is a programmer.

Anthropic's guide on scaling agentic coding describes a use for each of them, under the heading of enabling non-technical contributors. It concerns agentic coding tools, which are AI systems that act as autonomous coding agents and work with minimal human oversight.

According to the guide, product managers can write requirements informed by actual codebase constraints. For the product manager, that means his documents can reflect what the code really allows. The guide also says designers can turn Figma mockups into functional prototypes, so the designer's static screens can become something that runs.